**OK, my mod draws a button and a text box in Claude Code. How does my code find out someone used them?**

Through callbacks you pass as props. When the user presses a button, types into a field, or picks from a list that your mod drew, Claude Code calls that control's callback, and it runs in your module.

* `Button` takes `onPress(e)`. `e.surface` is the app the press came from.
* `Input` takes `onSubmit(value)`, called with the text when the user presses Enter, and `onInput(value)`.

```javascript
Button({ key: 'more', label: 'Add one', onPress: addOne })

Input({
  key: 'new-note',
  label: 'Note',
  value: '',
  onSubmit: addNote,
})
```

`addOne` and `addNote` are functions you define. Get both elements from `$.ui.resolve(e)` in your `ui.render` hook.